Mechanics at an independent garage type symptoms into a diagnostic agent built on Claude Managed Agents. The developer wants it to consult parts makers and service bulletin sites only, and cannot find where to say so.

The place is the agent toolset, the agent's set of built-in tools. Its `configs` entries for `web_search` and `web_fetch` each take either `allowed_domains` (the only hosts the tool can reach) or `blocked_domains` (hosts it can never reach). Each tool carries its own list, so search and fetch can have different restrictions. The field on the `web_fetch` entry could read:

```json
"allowed_domains": ["example.com", "example.org"]
```

Three limits apply. A list takes at most 64 domains, the domains must be ASCII, and a `web_fetch` domain cannot contain a path. The feature is in Beta on Managed Agents and requires the `managed-agents-2026-04-01` beta header.